**For error handling on the Claude API call that removes a Plugin installation setting: is there any specific error code to handle, and where in the response do I read it?**

One code is listed for the Remove Plugin Installation Setting endpoint (`DELETE /v1/organizations/plugins/{plugin_id}/installation_settings/{target}`): `sandbox_egress_restricted`, which comes with HTTP status 403. You find it in the response body as the value of `error.details.error_code`.

The endpoint, part of the Plugins API for Claude Enterprise organizations, can also return the Claude API's general HTTP errors. Two statuses deserve their own branches in your code: 404, for a target with no setting of its own or a member-owned Plugin, and `503` with `x-should-retry: true`, after which you wait a second or two and resend.